In three places, namely Claude, Claude Cowork, and Enterprise plugin marketplaces, Enterprise plans could have third-party skills and plugins scanned for malicious content as of August 6, 2026. The check was not on by default, and it carried beta status at that date. Anthropic's Claude changelog gave these conditions for the feature, skill and plugin security scanning.